Webhooks in Claude Managed Agents can notify a developer when an agent has finished its work. They can be combined with outcomes, the feature in which a written rubric describes what success looks like: the developer defines an outcome, lets the agent run, and gets notified by a webhook when it's done. Anthropic made webhooks available to developers building with Managed Agents on May 19, 2026.